Marisol runs the Slack workspace for a small design studio that tried having Claude help in its project channels. With the trial over, she plans to remove the app and expects Claude's replies, canvases, and pins to disappear with it.

They won't. Claude Tag, which is Claude working in Slack, keeps its own record of that work on Anthropic's side, separate from Slack. The messages, canvases, files, bookmarks, and pins in Slack stay there under her workspace's own retention settings. Anthropic doesn't remove them when Claude-side data is deleted, and once the app is uninstalled it can't.

Marisol therefore has two jobs. She deletes the Slack content in Slack, and she deletes Anthropic's record by disconnecting the workspace or uninstalling the app. On Slack Enterprise Grid, an uninstall doesn't always delete that record.